**Q: Team plan user here. There's a company skill in my Claude list that I never use. It's my list, so I should be able to delete it, right?**

Not fully. On Claude Team and Enterprise plans, the skills in the directory's "Your organization" tab are the ones available to your whole organization, including those that owners provisioned centrally and those that colleagues published to the organization. You can't fully delete these skills from your list.

Only an organization owner can remove them from the directory. If you think the skill shouldn't be offered at all, an owner of your Claude organization is the person to ask.